**Questions and answers about replaying Code w/ Claude 2026 San Francisco**

*What kinds of content did the event feature?*
Three kinds are named on claude.com: keynotes, demos, and conversations with the teams behind Claude.

*Where and in what year was this content recorded?*
San Francisco was the location and 2026 was the year, as the event's full name, Code w/ Claude 2026 San Francisco, indicates.

*Who was involved in the conversations?*
They were held with the teams behind Claude.

*Was the program limited to a live audience?*
No. Recordings were made at the event, and claude.com presents them as "ready to replay," meaning that they can be played back after the event.

*What does someone who missed the event get from the replays?*
That person gets recorded keynotes, recorded demos, and recorded conversations with the teams behind Claude, all captured at the San Francisco event in 2026.

*How is the event's name written?*
The name uses the short form "w/" and is followed by the year and then the city: Code w/ Claude 2026 San Francisco.